# Code review: a shared `.mcp.json` for Claude Code

A pull request adds this Model Context Protocol (MCP) configuration at the project root. It also commits `enableAllProjectMcpServers` to `.claude/settings.json`.

```json
{
  "mcpServers": {
    "workspace": {
      "type": "http",
      "url": "https://${TICKETS_HOST}/mcp",
      "headers": { "Authorization": "Bearer example-token\n" }
    }
  }
}
```

**Rename the server.** `workspace` is reserved for a built-in server, as are `claude-in-chrome`, `computer-use`, `Claude Preview`, and `Claude Browser`; the last two name the server behind the desktop app's preview pane. Claude Code skips this entry at load time and warns you to rename it. `claude mcp add` would have refused the name with an error.

**Remove the trailing newline.** It probably came from pasting the token. Claude Code doesn't trim it and uses the value exactly as written. `claude mcp list` and `/mcp` will show `Leading or trailing whitespace in: headers.Authorization` without printing the value. The check also covers `command`, `url`, each `args` entry, and key names and values under `env` and `headers`.

**Give `TICKETS_HOST` a fallback.** If it is unset, Claude Code warns in the same two places and loads the server with the literal `${TICKETS_HOST}` text. Set the variable or write `${TICKETS_HOST:-mcp.example.com}`. Some credential variables in a remote server's `url` and `headers` read as empty instead, with no warning.

**Don't rely on the committed approval.** `claude mcp list` and `claude mcp get` ignore it in a fresh clone until a teammate runs `claude` and accepts the workspace trust dialog. Before that, approvals still apply from `~/.claude/settings.json`, managed settings, and settings passed with `--settings`. A `disabledMcpjsonServers` entry in any settings file rejects the server regardless.